When a Claude Code session hands the review of actions to a separate classifier model, which stops whatever it considers unsafe, the session is running in the permission mode named auto mode. The user no longer does that review, with exceptions: certain actions still bring up a question, and the user's own explicit ask and deny rules stay in force. Organizations have the option of disabling this mode.